**Which lessons explain agent loops and tool use?**

*I've shipped plenty of backend services, but the agent vocabulary is new to me. People keep saying "agent loop", "tool use" and "thinking". Where in the Claude Academy material are these taught?*

All three topics sit together in one part of the Claude Academy course Claude Platform 101. That part is called "Teaching your agent", and each of your terms has a lesson in it: "The agent loop explained" comes first, then "What is tool use?", and finally "What is thinking?". "Teaching your agent" is the second part of the course. It follows the introductory part, "What is the Claude Platform?", and leads into "Extending your agent".